**Let members add plugin marketplaces** and **Let members add their own plugins** are two switches under Integrations on the Claude for Government **Config** page. Both narrow the **Any source** value of **Plugin sources**, the setting for where members can install Claude Code plugins from. While the first is off, members install only from marketplaces that the **Approved plugin sources** list allows. While the second is off, they cannot add their own marketplace from a file or folder on their machine.